Seeing the claude.ai sign-in screen on a newly installed copy of Claude Desktop is no sign of a problem for an agency that uses Claude for Government, because the app shows it until it has been configured. The administrator leaves the screen open without signing in. Getting to this point on Windows takes local administrator rights, as the installer registers a Windows system service. Installing and launching without signing in is the first step of the single-machine setup for Claude for Government.